**How to buy Tenable Hexa AI capacity**

Tenable Hexa AI is the agentic AI engine inside the Tenable One Exposure Management Platform, and it is powered by Claude. These steps follow the purchasing terms on its Claude Marketplace listing.

1. **Confirm the channel.** The product is available through Claude Marketplace.

2. **Check eligibility for commitment spend.** An eligible organization can apply part of its Anthropic commitment to the purchase. Eligibility is a condition, so an organization should not assume it qualifies. The listing invites organizations to contact the team to find the right path.

3. **Start from the minimum.** Capacity begins at 10M tokens a month.

4. **Size upward in packs.** Additional capacity comes in 1M-token packs. An organization that wants 13M tokens a month would therefore take the 10M starting level plus three 1M-token packs. The listing frames this structure as buying only what is needed.

5. **Match capacity to intended use.** Before choosing a figure, it helps to list the jobs that Hexa AI will do. One example from the listing is routine operations such as asset tagging and dashboard creation, which the listing says Hexa AI completes in seconds while removing friction-heavy manual work.